**Anthropic's GitHub and Google Sheets prompt engineering tutorials**

The GitHub tutorial was one of two prompt engineering tutorials that Anthropic offered, and it covered prompt engineering concepts with examples. The Google Sheets tutorial was the second, described as a lighter-weight version. This pairing was recorded in a reference answer within the evaluation of the Claude Cookbook guide on Retrieval Augmented Generation (RAG), published on July 2, 2024, so it reflects what was on offer at that time.